The Claude Agent SDK Excel Demo is sample code under the MIT license, provided as-is for demonstration purposes and intended for local development only. Support depends on the kind of problem. Issues with the demo itself go to GitHub Issues at github.com/anthropics/sdk-demos/issues. API questions go to Anthropic Support at support.anthropic.com. For issues related to the Claude Agent SDK, the place to look is the SDK documentation.